Before writing a case brief packed with citations, a student asks whether she can trust the cites her study assistant gives her. The law-student plugin from Anthropic's claude-for-legal repository raises this at the end of its cold-start interview. Claude is told to advise connecting a research tool, if she has one, before her first IRAC practice or case brief that leans on citations. The research connector it names is CourtListener, and in Cowork the place to wire it up is Settings → Connectors. If she has no such connector, the plugin says it will flag every citation as unverified, and she should cross-check each one against her casebook or bar-prep service. The advice is given both to students in bar prep and to regular law students.